**Q: Claude returns one long string with a plan and tagged values. How does the Cookbook's synthetic test data recipe turn that into a value per variable?**

A: The Claude Cookbook recipe "Generate synthetic test data for your prompt template" uses one Python regular expression per variable. Claude is told to output each value in a tag named after the variable, inside a `<variables>` block. In this code, `result` is Claude's reply and `variables` is the set of placeholder names from your template:

```python
extracted_variables = {}
for var in variables:
    var_match = re.search(f"<{var}>(.*?)</{var}>", result[result.index("<variables>") :], re.DOTALL)
    if var_match:
        extracted_variables[var] = var_match.group(1).strip()
```

The slice limits the search to the text from the `<variables>` tag onward, `re.DOTALL` lets a value span several lines, and `.strip()` trims surrounding whitespace.